Olga maintains an older reporting script at a university that talks to Zoom with no user signing in. It still runs, but when she tries to create a second app of the same kind for another department, she cannot.

Her script uses Zoom's JWT App Type, which was deprecated in June 2023. According to the zoom-oauth skill in the partner-built Zoom plugin (anthropics/knowledge-work-plugins), no new JWT apps can be created, and existing ones still work but will eventually be sunset. The skill says to migrate to Server-to-Server (S2S) OAuth or User OAuth, with S2S OAuth named for server-to-server automation.

Since Olga's script is backend automation, S2S OAuth is the fit. The skill's migration path points to `examples/s2s-oauth-redis.md` as the modern replacement and to `concepts/token-lifecycle.md`, because token behavior differs from JWT apps.